Three tool names begin with the prefix `agent_`: `agent_message_status`, `agent_status` and `agent_thread`. Alongside `ask_revnu`, `whoami`, `customer_sync` and `results_get`, they make up a group of seven agent and account tools. That group is part of a set of 24 tools listed in the Claude marketplace for the Revnu connector, through which Claude hands go-to-market work to an AI growth agent called Revnu.